A Claude Security finding (beta, Enterprise plans) carries a set of identifying fields. Title is a short descriptive name, and Severity is Critical, High, Medium, or Low. Category gives the finding type, with its CWE (Common Weakness Enumeration) ID when one applies. Location is the file path and line range, linked to the code, and a finding can cite several files and repositories. Status is Open or Resolved, with the date the finding was found. Assignee names the person it is assigned to, if any. History lists every change, newest first.